Users need to see something when a safety classifier stops Claude's streamed answer, and the API may supply no text for that purpose. A notice written by the app fills the gap and should be prepared in advance. The reason is that on a streaming refusal, `null` is a possible value for `explanation` and for `category`, the two descriptive fields inside `stop_details`.